For listing and setting workspace rate limits, the Claude API's beta reference defines two objects along with one type. The type names the kind of rate limiter and is called `BetaWorkspaceRateLimitType`. The objects are listed under the headings Beta Workspace Rate Limit Update Value and Beta Workspace Rate Limit Value, and their identifiers are `BetaWorkspaceRateLimitUpdateValue` and `BetaWorkspaceRateLimitValue`.